# How to list Claude Academy enrollments with curl

The List Academy Enrollments endpoint of the Claude API reports how the members of an organization are doing in Claude Academy courses. An Academy Enrollment is one member's progress in one course.

**1. Confirm that the organization qualifies.** Only Claude Enterprise organizations can call this endpoint. Claude Platform (Claude Console) organizations cannot, and neither can organizations that have HIPAA readiness enabled.

**2. Put the right key in the environment.** The endpoint accepts an Admin API key with the `read:academy` scope. Store that key in `ANTHROPIC_API_KEY`.

**3. Send the GET request.**

```bash
curl https://api.anthropic.com/v1/organizations/academy/enrollments \
    -H 'anthropic-version: 2026-10-21' \
    -H "Authorization: Bearer $ANTHROPIC_API_KEY"
```

Two headers travel with this call. `Authorization` carries the key as a bearer token. The `anthropic-version` header is optional, and this request sets it to `2026-10-21`.

**4. Read the result.** A 200 response is a JSON object with two keys. `data` is an array of Academy Enrollment objects, and `next_page` is either a string token or null.

**5. Fetch the following page.** When `next_page` holds a string, send it back as the `page` query parameter:

```bash
curl -G https://api.anthropic.com/v1/organizations/academy/enrollments \
    --data-urlencode "page=$NEXT_PAGE" \
    -H 'anthropic-version: 2026-10-21' \
    -H "Authorization: Bearer $ANTHROPIC_API_KEY"
```

Here `NEXT_PAGE` is a shell variable holding the token from the previous response. Each page contains 20 items unless the `limit` parameter sets another number between 1 and 1000.